**Q: For our Managed Agents migration, I planned to move only the Claude API calls that currently return errors from the `limited` sandbox. Is that enough?**

No. Whether a call works today is the wrong test, because the Claude API accepts many restricted calls before December 14, 2026. In Claude Managed Agents (beta), your list should contain two groups of sandbox calls, working or not. The first is every call made with a key that another organization owns, that is, an organization other than the one running the session or one you have trusted. A Claude Code routine token from a trusted organization still belongs in this group. The second is every call of the kind that fails from a `limited` sandbox with a key from any organization.